`MCP_CLIENT_SECRET` is an environment variable that supplies the OAuth client secret when you add a Model Context Protocol (MCP) server to Claude Code. Setting it skips the interactive prompt that `--client-secret` otherwise shows, which suits CI.

```bash
MCP_CLIENT_SECRET=your-secret claude mcp add --transport http \
  --client-id your-client-id --client-secret --callback-port 8080 \
  my-server https://mcp.example.com/mcp
```

The variable matters only when adding the server. Claude Code doesn't read it when you authenticate with `claude mcp login` or from `/mcp`.